Three employees on different laptops can't continue saved conversations on a Linux server, and the endpoint manager wants each laptop's reason.

She reads Claude Desktop's `main.log` in each device's logs directory. For a Linux or macOS SSH host, the last word of the newest `[SSH] Whether conversations on <host> may be resumed here:` line is the result. Versions before 18.19841.0 log `[SSH] Whether Claude Code on <host> goes to Amazon Bedrock and is held to it:`. She finds three endings:

* `install_lacks_bedrock`: the device isn't set up to send requests straight to Amazon Bedrock.
* `preinstalled`: the device has `sshHostProgramsPreinstalled` on.
* `credential_stays_here`: the credential kind doesn't work on a remote host, and the host's managed settings name no launcher for starting Claude Code.